The client-intake skill in Anthropic's claude-for-legal legal-clinic plugin specifies what to do when no research connector, such as the one behind the `[CourtListener]` citation tag, is reachable during a session. Claude is told to record the gap in the Sources line of the reviewer note, which is covered under `## Outputs` in the plugin's CLAUDE.md. A standalone banner is not to be emitted. The instruction appears in the Jurisdictional notes section of the intake summary template.